Halfway through long screenplay-editing sessions, a script-doctor app's cache metrics collapse to nothing. The developer traces it to a feature that raises Claude's reasoning allowance when the writer reaches the third act. The app calls Claude Sonnet 4.6 (`claude-sonnet-4-6`) on the Claude API and depends on cached messages for the growing conversation.

The allowance is `budget_tokens`, the fixed thinking budget of extended thinking, a deprecated setting for earlier models. Its value counts as part of the cached prompt. When it changes between turns, the prompt no longer matches what was cached, and the cached messages miss. The remedy is to pick one `budget_tokens` value when a session begins and send that same number on every turn of the conversation. If third acts need more depth, the developer can choose the larger budget from the very first turn.